A small architecture practice runs its Claude connection on a single host with Docker Compose. The developer adds a second internal server, a materials catalog, by listing it in one config file, and the proxy's log then says that it has no route.

For MCP tunnels in Claude Enterprise, that proxy log message is `no route for host`. On Docker Compose, two files have to agree. The tunnel client's file, `config/tunnel-client.yaml`, lists names under `servers`. The proxy's file, `config/mcp-proxy.yaml`, holds the routes. She goes through every name under `servers` and adds a route to `config/mcp-proxy.yaml` for each one that lacks it. After editing, she applies the change. Docker Compose commands for the tunnel run in the install's deployment directory.